A platform engineer named Tomasz has been asked to get automated feedback on every pull request at a furniture retailer. His first sketch involves a webhook server, a job queue and a bot account, all of which he would have to keep running himself.

Code Review removes that project. It is an Anthropic-hosted service that reviews pull requests through the Claude GitHub app. The review runs on Anthropic's infrastructure, so Tomasz has nothing to build and nothing to host. Once the service is turned on, it starts posting findings as inline comments on the lines that matter.

The thing for Tomasz to check first is the company's Claude plan, because Code Review is available on Team and Enterprise plans. An Owner of the Claude organization then enables it from the Claude Code admin settings.